On his first week as growth analyst at a meal-kit startup, Dayo is handed the website's tag setup with no documentation. He wants an inventory: which companies' tags are there, what sets each one off, and which are idle or doubled up.

That inventory is the work of `gtm-container-audit`, one of the skills in Google Tag Manager Skills by PaidSync.ai, a Claude marketplace plugin made by PaidSync. The skill audits a Google Tag Manager container, working from either the container's export or the live container. It goes through every tag by vendor and type and covers what each one fires on. Among the other things it looks at are paused tags, tags that have no trigger, and duplicate base tags.

If Dayo has only an export file, that is enough to begin. The live route uses the bundled PaidSync connector.